**Is a tool confirmation's `Result` a bool?**

*I tried `Result: true` when approving a tool call in Claude Managed Agents with the Go SDK. What's it supposed to be?*

Use one of two SDK constants in place of a boolean. A tool confirmation is the event you send to answer a tool call that paused for your decision, and its `Result` is either allow or deny:

- `anthropic.BetaManagedAgentsUserToolConfirmationEventParamsResultAllow`
- `anthropic.BetaManagedAgentsUserToolConfirmationEventParamsResultDeny`

If your own logic produces a bool, such as an `approve` function that you write, map it onto the constants. Here `current` is the paused event from `stream.Current()`:

```go
result := anthropic.BetaManagedAgentsUserToolConfirmationEventParamsResultDeny
if approve(current) {
    result = anthropic.BetaManagedAgentsUserToolConfirmationEventParamsResultAllow
}
confirmation := &anthropic.BetaManagedAgentsUserToolConfirmationEventParams{
    ToolUseID: current.ID,
    Result:    result,
}
```

Pass `confirmation` as `OfUserToolConfirmation` in an event sent with the beta method `client.Beta.Sessions.Events.Send`.